Someone building a screenplay-revision app wants Claude to browse a folder of scenes and read part of a long one before editing. She needs to know which file requests her handler has to support.

The Claude API's text editor tool (`text_editor_20250728`, named `str_replace_based_edit_tool`) puts the requested action in `tool_use.input.command`. The value is one of four: `view`, `create`, `str_replace` or `insert`. Her handler branches on it.

Browsing and reading both use `view`. It takes a `path` and an optional `view_range`, and the handler returns either the file contents or a directory listing:

```json
{"command": "view", "path": "scenes"}
```

For this request, her code lists the `scenes` folder and sends the listing back in a `tool_result`. It first confirms that the path resolves inside the project root.